**What chance performance looks like with 10 categories**

Roughly 10% accuracy is what pure chance should deliver when a support ticket can belong to any of 10 insurance categories and the choice is made blindly. One actual trial of such guessing appears in Anthropic's Claude Cookbook guide "Classification with Claude" (May 19, 2024), where the printed report showed 0.16 accuracy across a test set of 68 examples. Both numbers describe the guide's starting baseline, the Python function `random_classifier`, which returns a random category for every ticket.